`stdouttrace` is the OpenTelemetry for Go package that supplies a console exporter, the component that outputs spans. Its import path is `go.opentelemetry.io/otel/exporters/stdout/stdouttrace`. To print spans from the Anthropic Go SDK, create the exporter with its `New` function and the `WithPrettyPrint()` option:

```go
exporter, err := stdouttrace.New(stdouttrace.WithPrettyPrint())
if err != nil {
    panic(err)
}
```

Two values come back from the call, an exporter and an error, and the error is checked before the exporter is used.